**Q: Can a list from a Common Room manager report be saved so the team can work it?**

Yes, as a segment. When a drill-down into individual actions gives a manager a list worth acting on, such as "contacts Sam researched but never sent", the Common Room plugin's manager-report skill has Claude offer to save it. Claude collects the `recordId`s from the rows, paging with the cursor until the list is complete. It creates the segment with `commonroom_create_segment`, using no filter, an `entityType` of `contact` or `organization` to match the records, and a name based on the report and window. It then adds records with `commonroom_update_object`, up to 100 per call. Contacts and organizations stay separate because one segment holds one record type.